A pull request for a subtitle-translation plugin adds one line that tells Claude which geography should process the call. The reviewer, updating the project wiki, wants to record exactly which HTTP call the feature's data handling status describes.

That line belongs to data residency on Claude Platform, and the call in question is the Messages API endpoint, `/v1/messages`, when the request carries `inference_geo`:

```json
"inference_geo": "us"
```

The parameter selects where model inference runs, either `"us"` for US-based infrastructure only or `"global"`, the default, for any available geography. For `/v1/messages` with `inference_geo`, two statuses apply. Zero data retention is eligible, with restrictions on Covered Models, and HIPAA is eligible. The wiki entry should name the endpoint and the parameter together and keep the Covered Models caveat, which is attached to zero data retention.